A regular expression currently guesses which `thinking` blocks from a car rental agent are short status notes fit for customers and which are Claude's reasoning. It guesses wrong often enough to embarrass the team.

Claude Platform has two settings that remove the guessing. Under either one, every `thinking` block that has text is a progress update, meaning a note Claude writes before a tool call.

The first is thinking `display: "updates"`, sent together with the `thinking-display-updates-2026-08-18` beta, on a model that supports progress updates, such as `claude-opus-5-6` or `claude-fable-5-2`. The second is `type: "between_tools"` on Claude Sonnet 5.5. It requires no beta, and its responses contain no reasoning blocks.

With either setting, the agent's display rule becomes simple: show a `thinking` block when it has text, and show nothing when it is empty.